A coding assistant holds a large cached repository in its conversation. When a user moves from small edits to a tricky bug, the developer wants more thorough work from Claude, but her workaround of starting a new session throws away the history. Per-message effort in the Claude Messages API solves this. She adds a `system` message to the `messages` array that sets a new effort level, meaning how many tokens Claude spends on its responses, and the prompt cache is kept. This works only on models that support it. Claude Sonnet 5.5 does on supported platforms, through a per-message `output_config`. One condition applies there: with `thinking: {"type": "between_tools"}`, a per-message `output_config.effort` at a different level returns a 400 error, so varying the level by turn requires adaptive thinking, that model's default.